`/domino-debug-proxy` is a command included in the Domino Data Lab plugin for Claude. Its purpose is to debug Domino proxy and routing issues for web applications. According to the plugin's marketplace listing, it analyzes three files for misconfigurations: `vite.config.js`, `package.json`, and `app.sh`.

```
/domino-debug-proxy
```